**Keeping a usable backup model in auto mode or plan mode**

For failover to have somewhere to go in auto mode, the list of backup models in Claude Code needs at least one model that auto mode supports, since unsupported ones are passed over. Plan mode follows this rule as well during the time the classifier is reviewing commands. The place to add the supported model is the fallback model chain, through the `--fallback-model` flag for one session or the `fallbackModel` setting across sessions.